**Why the wheel can feel sluggish in the VS Code terminal**

A conversation that barely moves with each notch of the wheel may be running in a terminal that emits one event per notch and applies no multiplier. The VS Code integrated terminal works this way. Other terminals already amplify the events, for example Ghostty and iTerm2 when its faster scrolling is enabled. Because Claude Code can't tell amplifying terminals from non-amplifying ones, mouse wheel scrolling in its fullscreen rendering mode (research preview) may need manual tuning through `CLAUDE_CODE_SCROLL_SPEED` or the `/scroll-speed` command.